**Calling Claude Fable or Claude Opus 5.6 without the required retention**

Claude Opus 5.6 and Claude Fable 5, 5.1 and 5.2 are Covered Models, so they need 30-day data retention unless the organization qualifies for zero data retention with them. If the organization or workspace configuration falls short, the Claude API rejects the request with the message "In order to access this model, your organization or workspace must have data retention enabled." Claude Mythos models respond with a 404 in this situation, but for these Fable and Opus models the status is 400 and the type is `invalid_request_error`.